**I wrote a very thorough prompt and Claude's results came back oddly narrow. Can detail backfire?**

It can. Claude gives weight to every detail you include, so extra information can bias it and shrink the range of results. Claude Academy's AI Fluency for Scientists (beta) course shows this example of too much context:

```
I'm a third-year postdoc in an academic lab and my work focuses on why ER-positive breast tumors stop responding to tamoxifen, using 12 patient-derived organoid lines imaged every 6 hours on a spinning-disk confocal and segmented in CellProfiler, which is slow, so I think deep-learning segmentation is where AI would help most.
```

The line count, imaging interval, instrument, software and the writer's own guess about where AI would help all get weighed. Trimming to the question, model system and method is enough.